"Install as app" is the item in a Claude artifact's menu that installs the artifact as a desktop app. In Claude Desktop on Mac or Windows, a user opens the artifact's menu and selects it. The installed app then has an icon and a window of its own. Anthropic announced the option as a beta feature in the Claude changelog on November 24, 2026.